**Google credentials refused on Windows SSH hosts**

On a Windows host, a remote Code session is refused at start if the credential is gcloud sign-in, a credentials file or in-app Google sign-in. Those kinds require a Linux or macOS host, a sign-in on that host and Claude Desktop 20.12914.0 or later, and before that version in-app Google sign-in is refused. The credentials file must also sit below the user's home directory on the device. A credential helper or in-app Workforce Identity sign-in isn't subject to these limits. This is how Google Cloud's Agent Platform behaves with SSH remote sessions in Claude Desktop on third-party (3P).